A Claude connector, which links Claude to an outside application, can let Claude both read information and act on a user's behalf. From within a conversation, Claude may search files, retrieve documents, analyze data, create new content, update records and execute tasks across the connected applications. Which of these are available depends on the specific connector and on the permissions the user grants. Claude can take actions in a tool only where that tool's connector allows it.